**Getting the types right for a command check**

Elise, a full-stack developer, is adding a callback that inspects her agent's shell commands before they run. She isn't sure how to type it or how to get safely at the command.

The TypeScript Claude Agent SDK types such a programmatic hook as `async (input: HookInput): Promise<HookJSONOutput>`. `HookInput` is a discriminated union on `hook_event_name`, meaning that field determines the input's shape. Narrowing on it gives TypeScript the right `tool_input` shape for the event.

```typescript
import { query, type HookInput, type HookJSONOutput } from "@anthropic-ai/claude-agent-sdk";

const auditBash = async (input: HookInput): Promise<HookJSONOutput> => {
  if (input.hook_event_name !== "PreToolUse") return {};
  const toolInput = input.tool_input as { command?: string };
  console.log(toolInput.command);
  return {};
};
```

Elise then registers the callback in the `query()` options, matching it to the Bash tool for the `PreToolUse` event:

```typescript
hooks: {
  PreToolUse: [{ matcher: "Bash", hooks: [auditBash] }]
}
```